Two groups of sessions may survive after a project in claude.ai's new projects experience is gone. The first is a portion of the project's own remote sessions. The second applies to projects that began as classic projects and were upgraded: sessions older than the upgrade. Claude Enterprise organizations meet this limit when using Delete project in the Compliance API, which removes the project without guaranteeing that every session goes with it.